To find slow commands in Claude Code sessions, a performance engineer wrote one hook that saves a timestamp before each tool call and another that subtracts it afterward. The numbers jump wildly whenever a developer takes a coffee break at a permission prompt.

Claude Code can supply the measurement directly. Version 2.1.119, released April 23, 2026, added `duration_ms` to the inputs of the `PostToolUse` and `PostToolUseFailure` hooks. The field held the tool's execution time, and it excluded both permission prompts and PreToolUse hooks.

He can delete the timestamp hook and read `duration_ms` from the hook input instead. Because both hook events received the field, his report can cover failed tool calls too. The figure will not show how long someone waited before approving a call, since that time is left out.